**`inferenceModels` with an LLM gateway**

`inferenceModels` is the configuration key that gives Claude Desktop on third-party (3P) an explicit list of models for its picker. When the app's inference provider is a self-hosted LLM gateway, setting this key replaces model discovery, in which the app would otherwise fill the picker from the gateway's `GET /v1/models` response. Each entry has to use the model ID that the gateway expects. For a gateway with a LiteLLM-style routing prefix, such an ID looks like `bedrock/us.anthropic.claude-opus-5`.